A quality manager who has spent twenty years on statistical process improvement wonders whether AI belongs in that work or is a separate fad. David Humphreys, Chairman and CEO of the roofing maker TAMKO Building Products, treats it as part of the same work. In his interview with Anthropic he said TAMKO's culture has for decades been built on the quality teachings of W. Edwards Deming and on Six Sigma. He summed up the idea behind both this way: in manufacturing, variation is the enemy, and data is how you fight it, since a line that runs the same way every day makes a good product at a good cost and a drifting line does not. For that reason TAMKO did not see generative AI as separate from how it runs. Humphreys called it "the most powerful tool for fighting variation we've ever had."